**Why would the model number matter when picking a Claude API version on Amazon Bedrock?**

A teammate said our Bedrock traffic "might not qualify" for the `2026-10-21` API version. I thought API versions had nothing to do with models. Who's right?

**Answer:** Your teammate is. On Amazon Bedrock, Claude API version `2026-10-21` is offered only for Claude 4.7 and later models, so eligibility depends on which model each call targets. List the models your Bedrock code uses. Calls to Claude 4.7 or newer can adopt `2026-10-21`. Calls to a model numbered 4.6 or lower can't, and the order of work for them is fixed: change the call to a Claude 4.7 or later model first, and move it to `2026-10-21` after that.